**Q: Where does Zoom Phone expose metrics for calls that already happened, and is there a call for the locations it tracks?**

The Dashboard tag of the Zoom Phone API has an endpoint for each. As listed in the Phone reference of the partner-built Zoom plugin in Anthropic's knowledge-work-plugins repository, GET `/phone/metrics/past_calls` lists past call metrics under the operation ID `listPastCallMetrics`. GET `/phone/metrics/location_tracking` lists tracked locations under the operation ID `listTrackedLocations`. Neither path contains a parameter to fill in, and both are appended to the base URL:

```
GET https://api.zoom.us/v2/phone/metrics/past_calls
GET https://api.zoom.us/v2/phone/metrics/location_tracking
```